A cluster older than Kubernetes 1.30 doesn't meet the requirements for self-hosted Claude Managed Agents, and a newer one still needs three more things checked. Its network plugin must enforce NetworkPolicy, which on Google Kubernetes Engine (GKE) means Dataplane V2 or Calico. It must have nodes running gVisor, provided on GKE by a GKE Sandbox node pool. It also needs the Agent Sandbox controller, which GKE offers as the Agent Sandbox add-on.